**Briefing: how `daily-production-report` uses its inputs**

`daily-production-report` is a skill in the claude-for-manufacturing plugin. Its primary input is the consolidated dataset, the workbook in which the `data-consolidate` skill joins the plant's sources. It also reads the plan, output and downtime exports. According to the dataset's contract, the exports are not a second opinion. The skill takes the freshness picture and the classified mismatches from the dataset, and it takes rows at their native grain from the exports.

**Joins stay in the dataset.** Having exports open does not make them the place to link records. The dataset alone matches sources on the six keys, normalizes them through the documented ladder, and classifies failures into eight mismatch classes. It is therefore the only place to ask which parts came off which work order, where a suspect quantity physically sits, or what a lot traces to. Working that out from an export repeats the join by hand, the very job `data-consolidate` was written to end.

**Conflicting counts are both reported.** Suppose the joined view and the raw output rows give different counts for the same thing. The contract tells a skill that reads both not to pick one. The discrepancy is treated as a finding about the export, so the skill gives both numbers, identifies which is the dataset's and which is the export's, and leaves the plant to say which system is right. The contract points to `absent-is-not-zero.md` and names quiet resolution as the failure mode: "a supervisor reading one number never learns there were two."